So that a business owner can return later to unfinished items, anything skipped rather than resolved during a month-end close gets listed in the final recap. A missing receipt that the owner chose to pass over, for example, would be named there. This rule belongs to close-month, the skill in Anthropic's Small Business plugin that reconciles the ledger, refreshes the cash forecast and publishes the close packet.